**If my UI test passes, is my mod's layout correct?**

*I mount my Claude Code mod's pane with `$.ui.mount` for `desktop` and nothing errors. Can I take that as proof that the pane is valid and looks right?*

Don't stop at the mount. To catch an element tree that isn't valid for the app you named in `surface`, call `find` on the handle and assert that an element your own `ui.render` hook adds is present:

```typescript
// PANE holds what Claude Code passes to ui.render for this pane
const ui = await $.ui.mount({ ...PANE, surface: 'desktop' })
expect(await ui.find({ key: 'tab-two' })).toBeDefined()
```

Appearance is a separate matter. The test never checks how the app paints a tree, so whenever you build a new layout, open it in a real session and look at it there as well.